An action that is refused outright, with no approval prompt, is expected on Claude Code v2.1.337 or later in some sessions where auto mode has no working check, because the server's checks aren't arriving and the API has stopped accepting fallback classifier requests. One trigger is where the session runs: a `-p` run, a background session, an agent teammate's split pane, a Desktop routine, or the Agent SDK with its default behavior. The other trigger is managed settings or the `--settings` flag supplying `autoMode.soft_deny` or `autoMode.hard_deny` rules.